**One `anthropic.NewUserMessage` call, two arguments: passage and question**

In the Anthropic Go SDK, `anthropic.NewUserMessage` builds a user turn out of content blocks. For retrieval-augmented generation (RAG, meaning the application supplies text it looked up) with citations, a single call holds the whole prompt. The first argument is a `search_result` block carrying the retrieved passage, and the second is the user's question, made with `anthropic.NewTextBlock`.

```go
msg := anthropic.NewUserMessage(
    anthropic.ContentBlockParamUnion{OfSearchResult: &anthropic.SearchResultBlockParam{
        Source:    "https://docs.example.com/auth",
        Title:     "Authentication",
        Content:   []anthropic.TextBlockParam{{Text: "Send the API key in the Authorization header."}},
        Citations: anthropic.CitationsConfigParam{Enabled: anthropic.Bool(true)},
    }},
    anthropic.NewTextBlock("How do I authenticate?"),
)
```